An empty Python file is all that exists so far of the part of a marina's berth reservation system that will carry out Claude's requests to read and change rate sheets. The developer wants a starting shape before writing any file logic.

For Claude's text editor tool on the Messages API (`text_editor_20250728`, for Claude 4 and later models), the handler takes one tool call, pulls the command and path from its `input`, and branches:

```python
def handle_editor_tool(tool_call):
    input_params = tool_call.input
    command = input_params.get("command", "")
    file_path = input_params.get("path", "")

    match command:
        case "view":
            # Read and return file contents
            pass
        case "str_replace":
            # Replace text in file
            pass
        case "create":
            # Create new file
            pass
        case "insert":
            # Insert text at location
            pass
```

Each `pass` is a placeholder that the developer fills in. Path validation, backups, error handling and permissions checks still need adding, since this code reaches the local filesystem.